# Checklist: does a green build prove your thinking blocks are valid?

Claude models with preserved thinking, such as `claude-opus-5-6` and `claude-haiku-5-5`, produce thinking blocks that the API puts through a prefix check: a block fails if content before it changed after Claude produced it. Go through these items before believing a test suite that reports no failures.

**1. The test has failed at least once.** Drive a session through your own code, make Claude think, and alter something deliberately. Use `"drop_block"` as the value of `thinking.block_binding.prefix_mismatch_behavior` for this run, because the response then lists all invalid blocks, where an error would stop at the first. Remove the deliberate change afterward.

**2. Real sessions run in strict mode.** Each request carries the beta header `anthropic-beta: thinking-binding-controls-2026-08-01` and this setting, so any change by your code breaks the build with a 400:

```json
{
  "thinking": {
    "type": "adaptive",
    "block_binding": {
      "prefix_mismatch_behavior": "error"
    }
  }
}
```

**3. The sessions reach the risky code.** Include ones that compact, add tools late, change instructions, switch models or resume. Plain turns never execute those paths.

**4. The result isn't empty.** A run with no error and no `prefix_binding_mismatch` entry (the reason given in the response's `input_transformations` array) vouches only for the blocks it checked, in the sessions it ran. It is worthless when:

- no thinking block appeared in the session
- your code strips all thinking
- the model lacks preserved thinking
- the beta header was left out and the model might pass failing blocks without an error

**5. Silent losses are covered separately.** Reasoning can vanish without any error by way of `"drop_block"`, a batch item, a model switch, a move to another account, or code that returns no thinking. The beta header yields an entry for the first four. For the fifth, confirm that outgoing requests contain `thinking` blocks.